**Q: I've got a 1,500-token prefix. It caches on Claude Opus 4.8, so Opus 4.7 should be the same, yes?**

No, those two sit in different tiers. The minimum cacheable prefix, the shortest prompt prefix the Claude API will store, is 1024 tokens on Opus 4.8, Claude Sonnet 5, Sonnet 4.6, Sonnet 4.5, Opus 4.1, Opus 4 and Sonnet 4. It is 2048 tokens on Opus 4.7, Mythos Preview and Haiku 3.5.

Your 1,500 tokens clear the first threshold and miss the second. On Opus 4.7 the request still succeeds with its `cache_control` marker, but nothing gets written: you'll see `cache_creation_input_tokens: 0` and no error message.